Intentional infliction of emotional distress is given four baseline elements by the claim-chart skill's element templates in Anthropic's litigation-legal plugin, following Restatement (Second) of Torts § 46. They are extreme and outrageous conduct; intent to cause, or reckless disregard of the probability of causing, severe emotional distress; severe emotional distress; and actual and proximate causation. The template is a baseline, so the pattern jury instruction or statute of the user's jurisdiction controls and is confirmed before mapping.